`isolatePeerMachines`, the Claude Code setting that requires your approval before Claude's `SendMessage` tool reaches a session beyond this machine, works in one direction when it sits in a checked-in `.claude/settings.json`. That project file can switch the approval requirement on, but it cannot switch it off. A `true` in that file is not final, though: the `--settings` flag or another higher-precedence settings source can override it.